Discovering whether a regulator's site has a feed starts with three candidate paths, `/rss`, `/feed` and `/news.rss`. Another method is to open the page's HTML source and look for `<link rel="alternate" type="application/rss+xml">`. Once a URL turns up, a browser or `curl` should confirm that it returns XML or JSON. These are the first two steps for adding an unlisted source, as written in the Regulatory Source Catalog for the reg-feed-watcher skill in the regulatory-legal plugin of Anthropic's claude-for-legal repository.